**`scripts/office/validate.py` in the `pptx` skill**

`scripts/office/validate.py`, part of the `pptx` skill in Anthropic's anthropics/skills repository, runs schema, relationship, content-type, chart and slide checks on a deck, and each failure names its fix. For any template-derived deck, pass `--original`: it baselines the schema checks against the template, so the template's own XSD errors are not read as the new deck's. The skill tells Claude to run the validator after `writeFile()` and to fix faults in the generator script, not by hand-editing the packed XML.

```
scripts/office/validate.py deck.pptx [--original src.pptx]
```